An error handler in a veterinary clinic chain's reporting service logs every access failure as "bad credentials" and tells staff to paste the key again. Sometimes that helps, and sometimes it changes nothing.

The Compliance API, which this service calls, separates the two cases by HTTP status. A 401 Unauthorized with `error.type` set to `authentication_error` means the request carried a Compliance Access Key (`sk-ant-api01-...`) or an Admin API key (`sk-ant-admin01-...`) that does not authenticate. The key is unrecognized, deactivated or expired, and it must be re-enabled or replaced before the request is resent. A 403 Forbidden means the key is valid but has the wrong scopes, the permissions that a key carries, so pasting it again achieves nothing.

The handler should branch on the status code and `error.type`, which are part of the API contract. Message strings might be reworded over time.